**Is `/cma-onprem/` dead after upgrading self-hosted Claude Managed Agents from 0.16.0? I assumed the path prefix stays the same or gets retired, and I need to update the reverse proxy either way.**

Neither assumption holds: you need rules for two prefixes. The new release calls `/cma-server/`, so a proxy or firewall whose rules cover only `/cma-onprem/` paths can make requests to the upgraded server fail. For each `/cma-onprem/` rule, add the same rule for `/cma-server/`.

Leave the `/cma-onprem/` rules in place. Old sandboxes still use those paths, and so does the console on your server. This applies to upgrades from 0.16.0 or earlier where traffic to your server passes through a proxy or firewall.